**Planning a pilot for an unpublished Linked billing app: how big can it get?**

*Product wants 25 early adopters with a generous budget each.*

Both halves of that plan hit a limit. While a Linked billing app (beta, Claude API) isn't live, only people on its **Test users** list can link an organization, and the list holds up to 10 people. Each app has its own list. On budget, every person who links while the app isn't live must set a monthly spend cap of $50 USD or less. The realistic pilot is therefore 10 people at most, each capped at $50 USD a month or lower. To reach all 25, you need the app to be live, when any eligible customer can link.